Lower is better for leverage and higher is better for coverage and liquidity, so a model's Upside case should have the lowest leverage and the highest coverage and liquidity, with Base in the middle and Downside weakest. Claude tests that ordering to confirm that Upside carries the strongest credit profile. Where debt covenants are known, it adds explicit checks of actual metrics against the covenant thresholds. Both steps are part of the credit analysis, run only when prompted or required by the template, in the 3-statement-model skill of Anthropic's anthropics/financial-services repository.